`OTLPSpanExporter` sends spans to a backend over OTLP (OpenTelemetry Protocol). Wrapped in a `BatchSpanProcessor` and added to the global tracer provider, it delivers the spans that the `anthropic` Python SDK emits for Claude requests. The exporter needs no arguments here, because it reads `OTEL_EXPORTER_OTLP_ENDPOINT` and `OTEL_EXPORTER_OTLP_HEADERS` from the environment. It comes from the `opentelemetry-exporter-otlp-proto-http` package. The SDK's spans are in beta, and their names and attributes can change between versions.

```python
from opentelemetry.exporter.otlp.proto.http.trace_exporter import OTLPSpanExporter
from opentelemetry.sdk.trace import TracerProvider
from opentelemetry.sdk.trace.export import BatchSpanProcessor

provider = TracerProvider()
provider.add_span_processor(BatchSpanProcessor(OTLPSpanExporter()))
```